# Questions and answers: how administrator settings shape plugins in Claude Desktop for Claude for Government

**What is a plugin?**
It is a package that adds capabilities to Claude in one step. Skills, slash commands, sub-agents, and hooks are examples of what it can contain.

**Why do the upload and create options under Add give me only skills?**
Your administrators may have allowed skill creation without allowing you to add your own plugins. With those permissions, the upload and create choices under **Add** on the **Plugins** page are limited to adding skills.

**Can I bring in plugins from a catalog outside my organization?**
Such catalogs are called plugin marketplaces, and you can add one if your administrators permit it. Go to **Plugins** and select **Add > Add marketplace**.

**I added a marketplace, and it didn't download. Why?**
Two factors govern the download: the agency's network and the settings chosen by your administrators. Being allowed to add a marketplace does not mean that every marketplace you add can be downloaded.

**Where are the connectors my administrators provide?**
They appear under **Plugins > Connectors**.

**A plugin I installed declares its own connector. Will it connect?**
Not necessarily. Plugins may declare connectors in addition to the ones administrators supply, and administrator settings decide whether those plugin-declared connectors connect.